`tmux display-message -p '#{window_bigger}'` checks a size requirement for drawing a Claude Code mod's `Image` element (a PNG or raw pixels) in tmux inside iTerm2: the tmux window must be no bigger than the iTerm2 window. Run it in the tmux window in question:

```bash
tmux display-message -p '#{window_bigger}'
```

If it prints `1`, make the tmux window fit the iTerm2 window, then restart Claude Code.